The `list` subcommand of the matter-workspace skill, part of the regulatory-legal plugin in the anthropics/claude-for-legal repository, shows a practitioner their matter workspaces, the folders that keep one client or engagement separate from others. It tells Claude to enumerate `matters/*/matter.md`, read each file's front-matter or first few lines to extract status, and print a table. The currently active matter is marked with `*`, and any `_archived/*` matters appear under a separate "Archived" heading.

```
/regulatory-legal:matter-workspace list
```

```
| Slug | Client | Matter type | Status | Opened | Active |
|---|---|---|---|---|---|
```